Planning a drill for a break-in, a climbing gym chain's developer drafts a sequence where he waits for his manager to finish everything in the admin screens before touching a server.

The compromise response for a Claude Enterprise MCP tunnel runs differently: two people begin together. An Owner, meaning someone with the Owner or Primary Owner role, starts by archiving the tunnel and handles every step that names the Owner. The engineer who runs the tunnel stack starts by saving the logs, takes the remaining steps, and runs the commands in each cluster and host.

One limit belongs in his draft. After the logs are saved, the engineer continues only for a tunnel that has been archived. The check of each tunnel is the exception to that limit.